A drug's full competitor list is saved, and the user is consulted, before any move to Phase 2. The list goes into `waypoints/enumeration.json`, following the schema in `waypoint-schemas.md`, inside a newly created `<workdir>/waypoints` directory. Setting `current_phase="research"` in `waypoints/progress.json` waits until the user continues past the checkpoint. These outputs and this ordering close Phase 1, Enumeration, of the asset-comps skill in Anthropic's anthropics/life-sciences GitHub repository.